Security reviewer Noor watches a colleague sign in to Claude in PowerPoint with a Google account. After the Google screen, the browser lands on an Anthropic address, and Noor wonders whether the company's cloud access token just traveled through it.

It did not. In the Claude for Microsoft 365 add-ins on third-party platforms, the identity provider redirects the browser to a page on `pivot.claude.ai` in three flows:

- Google sign-in for Vertex AI
- MCP connector authorization (MCP is the Model Context Protocol)
- Microsoft admin consent

In none of them do access tokens for the cloud provider, the connector or the mailbox pass through Anthropic's servers. The first two redirects carry a one-time authorization code and a `state` value, and the admin-consent redirect carries only the consent outcome and tenant ID. Signing in to the add-ins with a Claude account involves no redirect at all.